**Does the old Files API beta header affect the expiry value I get back?**

*Some of our Claude API calls still send `files-api-2025-04-14`. We're adding expiring uploads in Java, and I want to know if the header matters when we read the expiry.*

It does. Requests carrying the `files-api-2025-04-14` beta header get the expiry value back only when the file has an expiry set. In the Anthropic Java SDK that value is read with `expiresAt()` on `FileMetadata`. The pattern to follow for expiry is `client.files()` with no beta header, available from Java SDK 2.56.0 now that the Files API is out of beta. There, `expiresAt()` returns an `Optional` that is empty when a file has no expiry.